**So if I add Fundraise Up for Donors to Claude, I don't need to know a charity's exact name? I could just say what kind of cause I care about?**

That's right. The Fundraise Up for Donors plugin accepts either starting point: you can name an organization, or you can describe a cause. According to the plugin's listing in the Claude marketplace, the assistant then does three things. It finds the nonprofit on the Fundraise Up platform, it lists that nonprofit's active campaigns, and it initiates a donation. The donation goes through the nonprofit's own Fundraise Up checkout.